Under a default cost basis strategy like FIFO, TRES Finance disposes of the earliest acquired lots first. A user may want a particular disposal to draw on an exact acquisition lot of their choosing instead. The tres-cost-basis skill of the TRES Finance plugin for Claude Code handles that per-transaction override of the default strategy through specific lot disposal, known as spec-ID rules.